**I've got a pile of ideas for cutting our Claude API bill: caching, batching, trimming prompts. Should I just start coding them?**

Size them first. For each lever that your spend profile shows to be applicable, work out a savings ceiling, the most it could save, before touching code. Those ceilings let you order the shortlist. How you state each one depends on your evidence, since an estimate must never look like a measurement:

| Data you have | How to state the ceiling |
|---|---|
| Usage and cost reports | Dollar range, labeled `measured` |
| App-side `usage` logs, or just a reported bill total | Percentage of the current bill |
| Only a read of the code | Relative buckets or an order-of-magnitude band |